# Capacity and Knowledge in the Current Claude Lineup

A large language model can be described by how much it reads, how much it writes and how recent its knowledge is. Anthropic's four latest models agree on the first two measures and split on the third.

Claude Fable 5.2, Claude Opus 5.6, Claude Sonnet 5.6 and Claude Haiku 5.5 each have a context window of 1M tokens and return at most 128K tokens on the synchronous Messages API. Every one of them takes text and image input, answers in text, works across languages and can use tools.

Tokens are not words, and the conversion depends on the tokenizer. With the current one, introduced alongside Claude Opus 4.7, a million tokens amounts to roughly 555k words or 2.5M Unicode characters. Earlier models fit about 750k words into a million tokens. A 200k-token window equals roughly 150k words.

Knowledge is dated in two ways. The reliable knowledge cutoff shows how far a model's knowledge is most thorough and trustworthy, while the training data cutoff spans the broader range of data used, and Anthropic's Transparency Hub has the details. Both cutoffs are October 2026 for Opus 5.6 and Sonnet 5.6, and June 2026 for Fable 5.2 and Haiku 5.5. On Anthropic-operated platforms, retirement comes no earlier than December 21, 2027 for the first pair, November 9, 2027 for Fable 5.2 and October 7, 2027 for Haiku 5.5.

Sonnet 5.6 (`claude-sonnet-5-6`) shows how these measures interact with cost. It matches Opus 5.6 in window size and cutoffs, is rated Fast, and charges $2 per million input tokens and $10 per million output tokens, half the Opus 5.6 base price. Its role is the best combination of speed and intelligence.